**The SDK's final-message helper for streamed Claude requests**

The final-message helper in the Claude SDKs collects a streamed response into the finished message. It is the tool to reach for when an SDK turns down a request because of a large `max_tokens` value. An SDK can refuse a request that could take more than 10 minutes without streaming. Sending the same request as a stream and letting the helper collect the result avoids the refusal. Each SDK has its own threshold for this check.